**Carrying a half-written block into the next request**

Suppose a turn halted in the middle of a paragraph and you plan to send a `user` message asking Claude to go on. That partial paragraph is hidden from Claude unless you act: place a copy of its text in a `text` block as the last item of the `assistant` message. While editing, look for `connector_text` blocks, and delete any that have neither a tool call nor a `fallback` block after them. Both steps prepare a tokenless turn in the Resumable Messages beta.